During live matches, a sports-commentary service has one agent session jotting down player statistics and another reading them from a separate sandbox. The reader lags behind, so the developer considers a one-second refresh.

That value is out of range. In Claude Managed Agents (beta) self-hosted sandboxes, the shared files are a memory store, and `EnvironmentWorker` reconciles them after tool calls at most once per sync interval. The interval defaults to 15 seconds and has a minimum of 5 seconds. In Python, where the unit is seconds, the fastest setting is:

```python
worker = EnvironmentWorker(
    client,
    environment_id=environment_id,
    environment_key=environment_key,
    workdir="/workspace",
    memory_sync_interval=5,
)
```

A shorter interval narrows the window in which a session reads stale files, and the cost is more memory-store requests. A change from one self-hosted session becomes visible to another only after both have synced.